Whether the SDK or your own code decides when the next page is fetched is the choice behind pagination in the Anthropic Go SDK. When a Go program wants a single loop over all items of a Claude API list and is content to let more pages load automatically, it calls a `.ListAutoPaging()` method and reads from the iterator that comes back. When the program wants page boundaries in its own hands, it calls a `.List()` method, receives one page as an ordinary response object, and asks for the next one through a helper such as `.GetNextPage()`.